**Q: Need a fixture for unit tests. What does the JSON look like when Claude runs past the search cap on the Messages API web search tool?**

Use this block:

```json
{
  "type": "web_search_tool_result",
  "tool_use_id": "srvtoolu_a93jad",
  "content": {
    "type": "web_search_tool_result_error",
    "error_code": "max_uses_exceeded"
  }
}
```

The code `max_uses_exceeded` means that the maximum number of web search tool uses was exceeded, a limit that you set with `max_uses` on the tool. Mock the HTTP status as 200, since the Claude API returns success even when the tool errors. Keep `content` as a single object, not a list. This block applies when Claude calls web search directly. If Claude exceeds the limit while calling web search from code execution, the code execution run ends with an error instead.